**From a desired time to a Claude Code cron expression**

For a weekday run at 9am local time in a Claude Code session, the schedule is `0 9 * * 1-5`, and for 9am every day it is `0 9 * * *`. An hourly task is `0 * * * *` on the hour or `7 * * * *` at 7 minutes past. Every 5 minutes is written `*/5 * * * *`, and March 15 at 2:30pm local is `30 14 15 3 *`. Each of these 5-field expressions is valid input for `CronCreate`, the tool that schedules session-scoped tasks.